# Briefing for plant supervisors: setup and the morning report

**Subject.** Claude for Manufacturing, Anthropic's plugin of skills for plant work. It is a reference implementation, neither actively maintained nor monitored.

**Setup.** The `onboarding` skill responds to "Set us up", "get started" or "configure the plugin", and later to changes such as "Our shifts changed" or "we added a plant". It tests which systems can be reached, locates the folder where scheduled exports land, and confirms what each file is. It establishes the shift pattern and the start of the production day, and learns the plant's own names for things. The result includes a list of anything still missing and the skills that each gap limits. Unknowns are deferred and never block setup: "I'd have to ask" counts as a complete answer.

**The report.** According to the plugin's README, `daily-production-report` builds what a supervisor otherwise spends 60 to 90 minutes assembling by hand. It contains:

- output against plan
- OEE (overall equipment effectiveness), its three components shown separately
- the downtime log, ranked by minutes and by how often things stopped
- scrap and downtime in dollars, not counts
- what moved since last week
- exceptions needing a decision today, each with one drafted schedule move and a trace of what that move displaces

**Dashboards.** When run as the morning pulse, the skill publishes one Operations Command Center dashboard per site to the user's Claude artifact store on the first run. Later runs update the same page, which shows today's numbers with 14- and 30-day trends built from stored days. The nonconformance (NCR) and 8D corrective-action skills maintain a Quality Register dashboard in the same manner, listing every open corrective action with customer notification clocks first.

**Visibility.** Both dashboards stay private until shared. A run says "updated" only if the publish actually returned.